# Decision guide: which ways of running Claude Code are eligible under Anthropic's BAA

Eligibility under Anthropic's Business Associate Agreement (BAA) depends on where Claude Code runs and how it authenticates. Two terms matter. ZDR is zero data retention, available for qualified accounts. The HIPAA configuration is what the Primary Owner of a HIPAA-ready Enterprise plan applies to Claude Code (local mode) and Cowork (local mode).

**Do you use the terminal with a Claude Enterprise sign-in, or the Code tab of Claude Desktop?** Both are eligible with the HIPAA configuration applied, and both are also eligible with ZDR enabled.

**Do you authenticate with a Claude Console API key?** ZDR is then the only route, and it requires a qualified account.

**Do you work in an editor extension or route traffic elsewhere?** These setups are available but not covered:

- the extensions for VS Code and JetBrains
- an LLM gateway or a custom base URL
- Amazon Bedrock, Google Cloud's Agent Platform or Microsoft Foundry

**Does the session run in the cloud or on a phone?** Cloud sessions are not covered, no matter whether they start from Claude Code on the web, from Claude Desktop or from this command:

```
claude --cloud
```

Claude Code in the Claude mobile app is not covered either.

**Is the feature one of the Claude Code betas?** Claude Code Review, Claude Code Security, Claude Code Computer Use and Claude Code Remote Control are all outside the BAA.